**Where Shift+Enter is unavailable in Claude Code**

Shift+Enter is not available as a newline shortcut for the Claude Code CLI in gnome-terminal, in Windows Terminal before 1.25, or in JetBrains IDEs such as PyCharm and Android Studio. In these environments, add a line break by pressing Ctrl+J or by typing `\` and then pressing Enter. Both alternatives work in every terminal with no setup.